**Answering tool calls that ask for permission (Claude Managed Agents)**

Some tool calls made by an agent in Claude Managed Agents pause until the client application responds. Runtime code spots them by checking each incoming tool-use event for an `evaluated_permission` of `ask`. None may be skipped, and the time to respond is on arrival of the event. The response takes the form of a `user.tool_confirmation` event sent by the client.